The Claude apps gateway handles identity for Claude Code by acting as an OpenID Connect (OIDC) relying party, meaning that it relies on an outside provider to authenticate developers. That provider can be Google Workspace, Microsoft Entra ID, Okta, or any standards-compliant OIDC provider. The gateway issues a short-lived session, and no long-lived secrets sit on developer machines.